**Memory sync conflicts in self-hosted sandboxes**

A memory sync conflict in a Claude Managed Agents (beta) self-hosted sandbox occurs when the agent changes a file that has also changed remotely since the last sync. The store wins. At the next sync, `EnvironmentWorker` keeps the store's version, overwrites the local file and logs a warning. The agent's `write` or `edit` call still succeeds and no error reaches it. The agent can re-read the file and apply its change again.